**Onboarding note for an engineer joining the inventory assistant team**

Welcome. Our assistant answers stock questions by looking up many warehouses at once, and it relies on programmatic tool calling: Claude writes one script that calls our lookup tool repeatedly in a code execution container, filters the results, and passes only the final output into its context window. The feature needs the code execution tool at `code_execution_20260120` or later.

**Where it can be deployed.** Customers sometimes ask about their preferred cloud. The Messages API offers the feature on the Claude API, on Claude Platform on AWS, on Claude Models on Google Cloud (Anthropic managed), and on Microsoft Foundry (hosted on Anthropic). Those four are the full set.

**The families we test.** Our evaluations cover Sonnet and Haiku. On the Sonnet side, the supported versions are Claude Sonnet 4.6, Claude Sonnet 5, Claude Sonnet 5.5 and Claude Sonnet 5.6, each available on all four platforms. Claude Sonnet 4.6 is the sole 4.x Sonnet among them. On the Haiku side there is just Claude Haiku 5.5, likewise listed on all four. Please don't add Claude Haiku 4.5 to the test matrix: it accepts the required tool version but doesn't support programmatic tool calling.

**What happens to container data.** Since the feature runs on code execution containers, whatever the script leaves there, such as execution artifacts and outputs, is retained for up to 30 days. The feature is therefore not eligible for zero data retention (ZDR), and our product descriptions should never say that it is.